**I saw a "Verified" label on the Windsor.ai for Paid Media plugin. I take it that means Anthropic has confirmed who the developer is?**

That reading is correct. In the Claude marketplace, Verified is a developer tier, and Verified plugins come from developers whose identity Anthropic has verified. Windsor.ai for Paid Media, a plugin made by Windsor.ai for creating, changing and reporting on ad campaigns from Claude, carries that tier. The stated meaning of the label concerns the developer's identity. The plugin is filed under two marketplace categories, Marketing and APIs.